**Q: I'm pretty new to C++ on Windows. My Zoom Video SDK project stops with `fatal error C1083: Cannot open include file: 'json/json.h'`, and I have no idea what provides that file. What do I install?**

That header belongs to the jsoncpp library. According to the Build Errors Guide in the Zoom plugin (Anthropic's knowledge-work-plugins repository), the error means that jsoncpp is either not installed or not in the include path. The guide installs it through vcpkg, which you first clone to `C:\vcpkg` and set up:

```powershell
# Install vcpkg
git clone https://github.com/Microsoft/vcpkg.git C:\vcpkg
cd C:\vcpkg
.\bootstrap-vcpkg.bat
.\vcpkg integrate install

# Install jsoncpp
.\vcpkg install jsoncpp:x64-windows
```

After the install, add this folder to the Additional Include Directories setting of the Visual Studio project:

```
C:\vcpkg\packages\jsoncpp_x64-windows\include
```